A Claude Code mod, which is a plugin whose code runs inside Claude Code, can act and speak on a user's behalf, and the `calls:` lines from `claude plugin validate` reveal how. Sending a prompt that may pass as the user's own words takes `$.prompt.submit`. Messaging the Claude of another session, a subagent, or a teammate takes `$.session.send`. Model calls drawing on the user's plan or API key come from `$.model.complete`. Launching a subagent through the `Agent` tool is `$.agent.spawn`, and invoking a connected MCP server's tool without any permission prompt is `$.mcp.call`.